Names in Zoom's SDK and API can drift from one version to another, so the names an Android Video SDK integration uses should be checked before release. The check is made against the docs or the raw docs, to validate that each name is the current one. This caution appears near the top of the Video SDK Android 5-Minute Preflight Runbook, part of the partner-built Zoom plugin in Anthropic's `anthropics/knowledge-work-plugins` repository.